**Our account manager wants zero data retention enabled for a client the same day they apply to Anthropic. Fine?**

Only if the status supports it. Applying for zero data retention (ZDR) and having it in effect are separate things on Claude Platform. Before you give ZDR to an end customer who applied, check that their data retention exemption is `active`. The date of the application doesn't replace that check.

Linking doesn't replace it either. When a customer links their user profile, the record that identifies their traffic to Anthropic, in the Verification Portal, that connects the profile to their organization without approving anything. ZDR has its own conditions and its own status field, so tell your account manager that the trigger is an `active` exemption.